# How to Plan Network Access and Logging for a Claude Desktop on 3P Rollout

This sequence is for an IT team deploying Claude Desktop on third-party (3P), the configuration in which the app uses an inference provider such as Microsoft Foundry, Amazon Bedrock, or Google Cloud's Agent Platform.

**1. Work through the firewall hosts group by group.** Anthropic's firewall rules sort the hosts to allow into five groups:

1. Always required hosts
2. Inference provider hosts
3. Hosts for updates, telemetry, and services
4. Hosts for optional features
5. Hosts for updates inside the virtual machine

Review each one, including the last, which concerns Claude's virtual machine.

**2. Track the agent egress allowlist as a separate item.** Allowing hosts on your firewall is a different thing from the agent egress allowlist in Claude Desktop on 3P. Give each its own line in the rollout plan, and don't mark one as done because the other is.

**3. Check for a proxy.** Devices that connect through a proxy are covered by separate network proxy guidance.

**4. Decide whether to export telemetry to your own collector.** The app can send session activity to an OpenTelemetry collector that you operate. Nothing flows there until you set the export up. With content capture, content goes only to the `otlpEndpoint` that you configure, and Anthropic does not receive it.

**5. Choose whether to keep the logs in files.** An organization that exports to its own collector can store the logs in files.

**6. Verify content capture on a device.** Content capture can be checked on a device, so a pilot machine is a convenient place to confirm it before the wider rollout.